The developer of a homework-help app meant to let each tutoring agent spend up to five dollars. She typed `"5"` into the spending limit, and in testing the agent stopped almost immediately.

Her problem is the unit. In Claude Managed Agents (beta), the spending cap on a session is called a budget, and its `max_list_cost.amount` field counts whole US cents. The value `"5"` is five cents, `"125"` is $1.25 USD, and `"500"` is the $5 she intended. The value is also written as a string. The API takes a string rather than a number so that floating-point rounding is never applied to the amount.

The corrected session creation in the Python SDK:

```python
session = client.beta.sessions.create(
    agent=agent.id,
    environment_id=environment.id,
    budget={
        "type": "limit",
        "max_list_cost": {"amount": "500", "currency": "USD"},  # $5
    },
)
```